**24 tools with the prefix relone_**

Twenty-four tools in one Claude marketplace listing share a single naming pattern: each starts with `relone_`. Two examples are shown here.

```
relone_list_object_types
relone_connection_status
```

The first is named for listing object types and the second for connection status. This set of 24 belongs to Relativity, the Claude plugin for standing up matters, managing workspaces, governing access and analyzing usage in RelativityOne.